The Google Sheets spec of the tabular-review skill, in Anthropic's corporate-legal plugin, names advantages that Sheets has over Excel. When the reviewed documents are in Drive, which it describes as common for VDR (virtual data room) exports and internal repositories, each row's document name should be a hyperlink to the file. Sheets supports this click-to-source pattern natively. The spec also says Sheets handles concurrent review better than a local `.xlsx`, making it the format to use when a deal team wants to divide verification work.